**How a workflow run's ending reaches the client**

A dynamic workflow run in Claude Managed Agents (beta) is a job that the agent divides among threads, and what a client observes at its end depends on how the end came about.

In the ordinary case, `workflow_run.status_ended` arrives on the session's stream and the agent receives an ending notice. The session usually remains `running` through the agent's turn on that notice. An idle with `requires_action` or `retries_exhausted` can arrive first, and an interrupt or the budget can hold the notice back.

An ending also affects outstanding tool calls. Any call from the run's thread that still waits on the client turns void when the run ends or finishes with that thread. No result is written for it, a later tool result can get a 400, and a late tool confirmation gets a 200 that says nothing about whether the tool ran. An interrupt is different, because it ends no run and the call might still be waiting.

Archive and delete can force an ending. With a run open, the server might answer either with a 400, whatever the session's status and possibly with `error.details.error_code` `"workflow_run_open"`, or it might accept and end the run. An accepted archive gives each open run `result.type: "stopped"`, but `workflow_run.status_ended` and any open phase's `phase_ended` must be read by listing the session's events, as the stream omits them. An accepted delete leaves no `workflow_run` event about the ending. Send neither while the work is still wanted.

Updating the session's `agent` never forces an ending: `sessions.update()` returns 400 with `workflow_run_open` while any run is open, including a paused one.